**Granting a comparison job access to results and activities**

Before a job can line up the attestation activities it has stored against today's Security posture results, it must be allowed to make two kinds of Compliance API read for that organization. Reading the Activity Feed takes `read:compliance_activities`, and reading the Security posture endpoint takes `read:compliance_org_data`, so the job needs the two together. If you prefer a single scope, `read:org_audit` replaces the pair. The credential that carries these scopes is a Compliance Access Key covering the organization.